**Debt paydown and cash sweeps in lbo-model**

Anthropic's lbo-model skill (model-builder agent plugin, anthropics/financial-services GitHub repository) flags debt paydown and cash sweeps as a common problem area in leveraged buyout (LBO) models. When a model has multiple debt tranches, the skill says, there is usually a priority order among them. A cash sweep, which applies available cash to paying down debt, should respect that priority waterfall. Balances cannot go negative, and the skill says to use `MAX` or `MIN` functions appropriately to ensure this.